**Claude 1 reference card**

Claude 1 came in four versions, all now retired on Anthropic-operated platforms such as the Claude API.

- **Model IDs:** `claude-1.0`, `claude-1.1`, `claude-1.2`, `claude-1.3`
- **Developers notified:** September 4, 2024
- **Retired:** November 6, 2024
- **Recommended replacement:** `claude-haiku-4-5-20251001`

A retired model is no longer available, and requests to it fail. Partner-operated platforms, namely Amazon Bedrock and Claude Models on Google Cloud (Google managed), set their own retirement schedules, so dates can differ there.